**The manifest `<Id>` and Claude Office add-in storage**

The `<Id>` in a Claude Office add-in manifest plays no part in finding the add-in's stored data, and it appears nowhere in the storage path. Storage is keyed on the origin, which is the `scheme://host:port` of the URL the manifest points to. Anthropic's `claude-for-msft-365-install` plugin gives a direct illustration: a pilot manifest and a production manifest with different `<Id>`s that both point at `https://pivot.claude.ai` share one store, since their origin is the same.